**Prompt review: a Claude Opus 4.6 repository agent**

Submitted prompt:

```text
Work through the todo-list and fix whatever blocks you.
```

**Finding 1: the prompt sets no rule for risky actions.** Without guidance, Claude Opus 4.6 might take actions that are difficult to reverse or that affect shared systems, such as deleting files, force-pushing, or posting to external services. If you want confirmation first, the prompt has to say so. Anthropic's sample prompt opens like this:

```text
Consider the reversibility and potential impact of your actions. You are encouraged to
take local, reversible actions like editing files or running tests, but for actions that
are hard to reverse, affect shared systems, or could be destructive, ask the user before
proceeding.
```

**Finding 2: the prompt gives no examples of what warrants confirmation.** Add the sample's three categories:

```text
Examples of actions that warrant confirmation:
- Destructive operations: deleting files or branches, dropping database tables, rm -rf
- Hard to reverse operations: git push --force, git reset --hard, amending published commits
- Operations visible to others: pushing code, commenting on PRs/issues, sending
messages, modifying shared infrastructure
```

**Finding 3: "fix whatever blocks you" places no limit on the method.** The sample addresses obstacles in its final paragraph:

```text
When encountering obstacles, do not use destructive actions as a shortcut. For example,
don't bypass safety checks (e.g. --no-verify) or discard unfamiliar files that may be
in-progress work.
```

**Requested change:** add all three blocks. Under the revised prompt, Claude Opus 4.6 is still encouraged to edit files and run tests on its own, and it is told to ask before an action such as pushing code.